The operations lead at a small marketing agency keeps the list of tools that the team may add to Claude. A colleague has asked for a transcription plugin, and before approving it the lead wants to know whether the company behind it is a known party or an anonymous publisher.

The marketplace page for Video to Text answers this in its developer details. The plugin is made by Pagespool, and its developer tier is shown as "Verified." Anthropic's marketplace defines the tier in one sentence: "Verified plugins come from developers whose identity Anthropic has verified." The label therefore describes the developer's identity. For the lead's list, the accurate entry is that Video to Text comes from Pagespool, a developer whose identity Anthropic has verified.